The `calculator` tool in the Claude Cookbook "Tool evaluation" notebook (Python, September 10, 2025) performs arithmetic by evaluating an expression with restricted builtins:

```python
result = eval(expression, {"__builtins__": {}}, {})  # noqa: S307
```

It does not support `round()`, `int()`, `floor()`, `cos()`, `sin()`, `sqrt()` or the `math` module. In the sample report, with the notebook's model set to `claude-sonnet-4-6`, the agent recommended adding common trigonometric, rounding and square root functions, or a library like Python's `math`. This use of `eval` is for demonstration; production code should use a safer alternative such as a math expression parser.